**Q: Bit skeptical here. The cookbook talks about thousands of tools, yet the demo looks tiny. Will I have to redesign the search for a big library?**

According to the Claude Cookbook recipe "Tool search with embeddings", you won't: its semantic search approach, which finds relevant tools through embeddings, scales without modification to libraries of hundreds or thousands of tools. The demo is indeed small. It uses a library of 8 tools in two categories, Weather and Finance, with examples such as `get_weather` and `get_stock_price`. That size was chosen purely for demonstration clarity. The Python recipe notes that production applications might manage hundreds or thousands of tools across internal APIs, database operations or third-party integrations.